**`ant` CLI 2.0.0 and the API key header**

`ant`, the Anthropic CLI, sends the API key as a bearer token in version 2.0.0, the first version to use Claude API version `2026-10-21`. This holds for a key in `ANTHROPIC_API_KEY` and for one piped to `--api-key-stdin`. If `--base-url` or `ANTHROPIC_BASE_URL` points `ant` at a proxy or gateway that reads `X-Api-Key`, change that proxy or gateway to read `Authorization`. The request log printed with `--debug` reflects the new header:

```text
# Before
X-Api-Key: <REDACTED>

# After
Authorization: Bearer <REDACTED>
```